Joe Tustin, Cyera's Principal Technologist, Applied AI, said in Anthropic's case study that he tests as many models as possible. He described his criteria this way: "I look for how models keep the thread through the task and how it handles arriving at crossroads—does it take the distraction bait or evaluate when to stop?" His verdict was that Claude holds context, follows instructions and has been consistent as his daily driver. The version he names elsewhere in the study is Claude Opus 5.